**So the clinical-trial-protocol skill handed me a finished document, which is great. What does it say still has to happen before a study could actually start?**

The completion summary of the clinical-trial-protocol skill in Anthropic's anthropics/healthcare repository calls the output a draft for planning and discussion purposes only. It lists eight items required before study initiation:

- Biostatistician review and sample size validation
- Clinical expert review of study design and endpoints
- An FDA Pre-Submission meeting or IND/IDE feedback (IND is the drug pathway, IDE the device pathway)
- IRB review and approval
- Sponsor completion of all [TBD] items
- Legal and regulatory review
- Site investigator review
- Finalization of the data safety monitoring plan

The summary appears at the end of Step 5, after `waypoints/protocol_complete.md` has been assembled.